**I assumed the Webflow SEO & Lead Generation – Automations.app plugin only checks search-ranking stuff. Does it ignore forms and how the site does on phones?**

No, it covers both. According to its Claude marketplace listing, Webflow SEO & Lead Generation – Automations.app reviews six areas of a Webflow site: CMS page templates, indexing, redirects, mobile performance, forms and tracking. CMS page templates are the layouts used for pages built from content management system entries, and indexing refers to search engines including pages in their results. Mobile performance is on the list, and so are forms and tracking. That range matches the plugin's stated purpose, which is to audit a Webflow URL and turn either SEO gaps or lead capture gaps into practical changes.